Tokens, web searches and code execution each add to what a Claude Console organization pays, and all three can be read programmatically as service-level amounts in USD. Priority Tier costs are left out of that report, since Priority Tier follows a different billing model, so an organization that uses it will not see those charges there. The endpoint that returns the breakdown is `/v1/organizations/cost_report`, known as the Cost API within the legacy Usage and Cost API.